# Predict the outcome: four scenarios for Anthropic federation rules on Azure

In each scenario, an Azure workload presents a v2.0 Microsoft Entra ID token to Anthropic for Claude API access. A federation rule decides whether the token's claims are acceptable.

**1. A VM has a system-assigned identity and two user-assigned identities. The rule matches the `oid` of one user-assigned identity, and the token request has no `client_id`.**
Azure falls back to the system-assigned identity without warning, so the token carries another object ID and the `oid` match fails. Adding `client_id=<IDENTITY_CLIENT_ID>` selects the intended identity, and Azure recommends sending it always.

**2. The same VM has its system-assigned identity disabled.**
The token request fails outright, as it does once a second user-assigned identity is attached and `client_id` is absent.

**3. An engineer matches `azp` in place of `oid` for a managed identity, using the identity's client ID.**
The rule admits the same single identity. The `azp` claim can authorize every workload sharing one app registration, but each managed identity has a unique `azp`. The default remains `oid`, whose value is the **Object (principal) ID** shown on the resource's **Identity** page or, for a user-assigned identity, on that identity's **Overview** page. With either claim, the rule's `audience` must equal the token's `aud`, the client ID GUID of the audience app registration.

**4. One workload runs on Container Apps and another on Azure Kubernetes Service with Entra Workload Identity. A reviewer expects the object ID in different claims.**
The reviewer is mistaken. On both paths the token has the tenant-specific Entra issuer and places the managed identity's object ID in `sub` and `oid`. The paths diverge only in how the token is obtained.